Orders and shipping, two subagents in the support-desk example of anthropics/single-agent-loop-kit, were marked for merging by the audit of 2026-10-08. The plan lists orders as `merge:shipping` and shipping as `merge:orders`, both with high confidence. It gives two reasons: shipping never runs without orders right before it, and shipping needs the tracking id that orders returns. The coupling map showed orders followed by shipping in 96 of 96 shipping traces.